From a terminal, an organization's Messages API rate limits can be checked directly against the Claude API with one curl request. The key goes in an `Authorization: Bearer` header, read here from the environment variable `ANTHROPIC_API_KEY`. The `anthropic-version` header may be included, as it is below with the value `2026-10-21`, or left out, because this endpoint treats it as optional. The request targets the beta List Organization Rate Limits endpoint, `/v1/organizations/rate_limits` on `api.anthropic.com`.

```bash
curl https://api.anthropic.com/v1/organizations/rate_limits \
    -H 'anthropic-version: 2026-10-21' \
    -H "Authorization: Bearer $ANTHROPIC_API_KEY"
```